**Are there unanswered calls when the output is ready?**

Ask this once background work that you marked `status: "running"` has something to deliver. If Claude's latest response contains tool calls, the output rides in the same `user` message as their answers. If that response ended the turn and wasn't empty, the output can go alone as the whole message. Don't apply either case to an empty response, or to one with a server tool call or MCP connector call still lacking a result, since those follow their own rules. Async tools on the Claude Messages API call this delayed block a late result.